Preparing for a follow-up interview, counsel at a construction firm asks what the site foreman said about overtime approvals. She needs an answer she can trace, and she needs to be told plainly if he said nothing on record. The internal-investigation skill in Anthropic's claude-for-legal repository (employment-legal plugin) treats "what did X say about Y" as a factual query. Claude is told to answer from the investigation log's entries and to cite their entry IDs, so she can check each one.

If the log contains nothing on the topic, the skill gives Claude this wording: "I have not seen any information on [topic] in this investigation log ([N] entries reviewed). This may be worth flagging as a gap." The reply states how many entries were read and raises the possibility of recording the absence as a gap.